**Q: Moving a Claude workload from the Claude API to Amazon Bedrock. Will my prompt caching size checks and usage parsing carry over unchanged?**

A: Don't assume so. Anthropic's per-model minimum cacheable prompt lengths apply on four platforms: the Claude API, Claude Platform on AWS, Claude Models on Google Cloud (Google managed) and Claude in Microsoft Foundry. Amazon Bedrock (`bedrock-mantle`) is run by AWS and is not one of the four, even though Claude Platform on AWS is.

For Bedrock, check three things in AWS's [Bedrock prompt caching documentation](https://docs.aws.amazon.com/bedrock/latest/userguide/prompt-caching.html): the minimum lengths, the failure behavior, and the names of the usage fields that your parsing code reads.